A library's catalog-enrichment job needs Claude API access using tokens from the library's identity provider. The developer tries to admit any token addressed to the right recipient, with no other check, and Anthropic refuses to accept that rule.

In Workload Identity Federation (WIF), which exchanges a JWT for an Anthropic access token, a federation rule's `match` block determines whether an incoming JWT is accepted. It has four matchers: `subject_prefix`, `audience`, `claims` and `condition`. At least one of `subject_prefix`, `claims` or `condition` must be set. Anthropic rejects a block containing only `audience`, or no matchers at all, to guard against rules that would accept every token from an issuer.

The developer can keep `audience` and add `subject_prefix` with the job's `sub` value. The JWT must satisfy every populated matcher, so a token with the right audience and a different subject is not accepted.